**I'm modeling Access Transparency events in our database. Is `reason_code` free text, or can I treat it as an enum?**

Treat it as an enum. On `anthropic_access` and `cmek_preserve` events in the Compliance API Activity Feed, `reason_code` states why Anthropic viewed or preserved your content, and the set of values is closed. Four codes exist:

- `safety_review`
- `incident_response`
- `policy_violation_investigation`
- `csae_report`

The first two describe content that was viewed, and the last two describe content that was preserved. Should Anthropic add another code, it will update its Access Transparency documentation, so that is where a new value would be listed.